A craft brewery's distributor portal has two stored secrets for Claude, and the developer wants the newer one to take over the keg-tracking address that the older one covers. Editing the newer one fails because that host and path combination is already taken.

These are Bundle credentials in the Claude Tag API (beta; Claude Enterprise organizations only), and the failure is `credential_already_exists` with status `409`. The older credential's ID comes back in `error.details.credential_id`. The developer reads it first, since it might hold someone else's secret that can't be restored, and sees that both credentials have the same type.

With matching types, the replacement is an update of the existing credential:

1. Update the older credential with the new secret and settings.
2. Send `null` for each optional field that goes unused.
3. Delete the newer credential, the one whose update was refused, if it's no longer wanted.